**`CallbackEndpointError` (`-32027`)**

`CallbackEndpointError`, code `-32027`, is used only in webhook mode of the MCP Events extension proposal (SEP-3415, created 2026-10-05), the mode in which a client registers an `https` callback URL and the server POSTs signed events to it. The error means that the client-supplied callback endpoint failed verification or could not be reached. `data.reason` holds one of the `lastError` categories: `connection_refused`, `timeout`, `tls_error`, `http_4xx`, `http_5xx` or `challenge_failed`.